Exit conditions for a computer use agent loop (the cycle in which Claude requests desktop actions through `computer_toolset_20260801` and the application returns results) come in a pair. The first is a response in which Claude requests no tools, which signals that the task is complete. The second is reaching the maximum number of iterations. That cap is a safeguard against infinite loops and the unexpected API costs they could cause. In Anthropic's Python SDK example it is expressed as:

```python
for _ in range(max_iterations):
```